**Q: Our team is split between AWS and Google Cloud. Where can we actually use Claude's dynamic workflows, the thing where an agent writes a program to coordinate lots of other agents?**

Three platforms offer it, and both of your clouds are represented:

- Claude API
- Claude Platform on AWS
- Claude Models on Google Cloud (Anthropic managed)

On all three, dynamic workflows come through the Managed Agents API, and the status is beta. The feature belongs to Claude Managed Agents: an agent writes a workflow and starts a run of it, and the server executes that run in the background. You turn it on or off with the `workflows` setting in the agent's `multiagent` block, and it requires the `managed-agents-2026-04-01` beta header.